Getting a specific tool called on Claude Opus 5.5 or 5.6, Claude Sonnet 5.5 or 5.6, Claude Fable 5.1 or 5.2, or Claude Mythos 5.1 or 5.2 is done by naming that tool in the prompt. `strict: true` gives schema-valid arguments, and structured outputs can serve as an alternative approach. Forcing the call is not available, since the Claude API answers the types `any` and `tool` with a 400 on these models. The `tool_choice` parameter should be set as follows:

```json
{"tool_choice": {"type": "auto"}}
```